**Am I right that the value-creation-plan skill attaches a confidence rating to each revenue lever, not only a dollar figure?**

That's correct. For each revenue growth lever, such as cross-sell or new market entry, the `value-creation-plan` skill in Anthropic's anthropics/financial-services repository tells Claude to record five things. These are the current state and the target state, the revenue impact in dollars, the timeline to impact, the investment required, and a confidence level. The confidence level takes one of three values: high, medium or low. An entry for sales force effectiveness, for example, would state where the company stands now and where it should get to, what revenue that adds, when, what it costs, and how confident the estimate is.